**A session has disappeared from `/resume`**

An older Claude Code session can vanish from the `/resume` picker with no notice. One cause is the background cleanup sweep, which deletes transcripts silently, after which the picker stops listing them. The reverse can also happen: a transcript may survive beyond its retention period, because the sweep is sometimes postponed or not run. The number of days that the sweep works from comes from the `cleanupPeriodDays` setting.